Someone who has just been handed responsibility for a company's Claude setup starts by working out which organization type is involved, since the relevant admin guidance differs by type. If colleagues use Claude apps like claude.ai, the settings are at claude.ai/admin-settings and it is a Claude Enterprise organization. If they build software on the Claude API, the settings are at platform.claude.com/settings/organization and it is a Claude Console organization.